Before a translator on his team installs a document tool, an IT technician wants a plain answer to two questions: where does the thing run, and how does it connect to Claude? He keeps an inventory of software on company laptops and needs to know which category this one belongs in.

The tool is Nutrient DWS, and its Claude marketplace listing answers both questions. It is a local extension for Claude Desktop, built for document processing with Nutrient. It runs as a stdio MCP server, meaning an MCP server that communicates over standard input and output. The technician can therefore record Nutrient DWS as a local Claude Desktop extension and note "stdio MCP server" as the way it runs. Local does not mean that everything stays on the laptop, since some of its requests use the Nutrient API.